**Q: How would I find out that a managed setting in our Claude Desktop deployment is being retired?**

Look in the Setup window. For third-party (3P) deployments, Claude Desktop v1.52386.0 (2026-09-10) added a deprecation notice there. The notice appears under any managed-configuration setting that is scheduled to stop being accepted, and it names two things: the date, and what to use instead. On that version or later, reviewing the Setup window tells you which of the settings are on their way out, when each one ends, and how to replace it.